A controller finishing a long session in Claude Code types "that's all" and dislikes being pulled into surveys. In the TRES Finance plugin, Step 0 (End-of-Conversation Prompt) of the `tres-request-skill-update` feedback skill tells Claude to ask casually:

> **Before you go — any feedback on how this session went? Bugs, ideas, or things that could be better? Happy to log it for the team in 30 seconds.**

If she declines with "no", "I'm good" or "nah", Claude is to say "No worries, have a great day!" and stop without pushing further. If she shares something, Claude is to move into the guided flow at Step 1 but keep it lightweight and skip questions she already answered. The tone is to stay light and optional, so it never feels like a mandatory survey.